Partners keep telling Aisha, who owns a shipping rates API, that the live service no longer behaves the way its documentation says. She wants to check the real implementation against the written description. In the Swagger Contract Testing plugin from the Claude marketplace, the drift-testing skill handles this. It verifies API implementations against OpenAPI specifications using the Drift CLI, a command-line tool. The aim is catching spec drift, where an implementation and its spec stop matching, which is the complaint Aisha is hearing. The skill also supports Bi-Directional Contract Testing (BDCT). It is meant to be used when the user mentions topics such as Drift, so Aisha can ask for a Drift check of her API against its OpenAPI spec.